**WeInc: publishing websites from a Claude chat**

WeInc is a connector in the Claude marketplace that builds real websites and puts them on the internet from inside a Claude conversation. It is meant for any kind of business or project, and a site can have its owner's own domain, a contact form and online booking, with later changes made by chat. Each of the user's sites shows up in the conversation as a picture card.

There are two ways to begin. The first starts from a page that Claude has already made. When the user says "put this page online", WeInc hosts that exact page as a real website. The page gets a web address of its own and a contact form whose messages reach the owner. The user downloads no files and sets up no hosting.

The second way starts from a plain description. WeInc can build sites for a restaurant, salon, plumber, law firm, clinic, gym, church, school, charity, consultant or shop. It also builds online stores, blogs, portfolios, landing pages, and wedding or event pages that collect RSVPs. WeInc's listing says that a finished draft, carrying the services, prices and hours from the description, arrives in the user's WeInc account in seconds.

The connector requires a WeInc account. Creating one at my.we.inc costs nothing, and the user signs in a single time. According to WeInc, making and changing sites is free, and Claude asks before anything goes live.